**Questions and Answers: The Draft Status of a /claim-chart Output**

The `/claim-chart` skill belongs to the litigation-legal plugin in Anthropic's claude-for-legal repository and builds element-by-element charts for patent and civil claims. It marks its output as a draft in several places.

*What does the spreadsheet itself say?*
Its top row carries the work-product header, and an accompanying notice ends: "Nothing in this chart has been filed or served; it is a draft for attorney review."

*Can the chart be circulated freely?*
The notice warns that the chart inherits the privilege and confidentiality status of the documents behind it, and that distribution beyond the privilege circle can waive privilege. It says to store the chart with the matter's privileged files and to make distribution decisions deliberately.

*What does the user see after the files are written?*
The skill calls for a one-screen readout of claims or counts, targets, jurisdiction, phase, element counts by state and file locations. The civil gap list or patent needs-evidence list is singled out as the priority list. A reminder states that every cell is a lead and that the chart is a draft rather than a contention, brief or order of proof.

*What changes when the role is Non-lawyer?*
The chart is still delivered, with a warning that it is a research draft and not a legal filing. The warning says that serving contentions, filing a brief or relying on the chart for a merits opinion carries Rule 11 and substantive legal consequences, and that an attorney in the relevant jurisdiction must review it before any legal use. A one-page attorney brief summarizes the claim or patent, side, jurisdiction, phase, elements, supported/gap/needs-discovery counts and the three most load-bearing open questions.